Does content that a legal team puts into Claude get used for model training? On the Team and Enterprise plans, the default is that Anthropic does not train its models on customer content. That default comes from Anthropic's commercial terms, and it covers the plans on which reviewers share a Claude project and work from the same playbook files.